**When does a new Cowork session pick up my Content capture choices?**

*Q: I just changed the Content capture checkboxes for our Cowork OpenTelemetry export. Which settings will tomorrow's sessions use?*

A new Cowork session follows whatever selection is saved at the moment it starts. The **Content capture** checkboxes, found under **Monitoring** in **Organization settings > Data and privacy**, choose which content (prompts, responses, tool inputs, full API traffic) events carry beyond metadata. New chats can follow the saved selection too.

A Cowork session that runs on the user's computer reads the selection as it starts. If it can't read the selection, its events carry no content. Monitoring is available on Team and Enterprise plans, and the checkboxes aren't available to every organization yet.